**Reading academy enrollments with the Anthropic Rust SDK**

*My manager wants a report of our organization's academy enrollments, and maybe a way to enroll people in bulk. What can I do from Rust?*

The report has a method, and the enrolling does not. `client.organization().academy().enrollments()` in the Anthropic Rust SDK has a single method, `list(EnrollmentListParams)`. It sends `GET /v1/organizations/academy/enrollments`, and awaiting it returns `Page<AcademyEnrollment>`, a page of enrollment entries.

Written out in full, the call is `client.organization().academy().enrollments().list(EnrollmentListParams)`. Since `list` is the only method on `enrollments()`, this resource has no call to create, update or delete an enrollment, and none to retrieve a single enrollment by ID.